**Briefing: how the doc-coauthoring skill has Claude learn a writer's preferences**

Doc-coauthoring is a skill in Anthropic's anthropics/skills GitHub repository. In Stage 2 it builds a document one section at a time, and several of its instructions treat feedback on one section as guidance for the next.

**During curation.** After brainstorming numbered options, Claude is told to ask which should be kept, removed or combined, and to request brief justifications so it can learn the user's priorities. "Remove 3 (duplicates 1)" is one sample reply, and "Remove 6 (audience already knows this)" is another. Numbered answers are not required. A user who says "looks good" or "I like most of it but..." is giving freeform feedback, and Claude is to extract what they want kept, removed or changed, apply it and move on.

**After drafting.** Claude replaces a section's placeholder text with the draft using `str_replace`, shares the artifact link or confirms completion in the named file, and asks the user to read it and say what to change. It adds that being specific helps learning for the next sections.

**With the first draft.** The first drafted section comes with a note asking the user to describe changes instead of editing the document directly. The reason given is that this helps Claude learn their style. "Make the third paragraph more concise" is a sample request.

**When the user edits anyway.** If they change the document themselves and ask Claude to read it, Claude is to note those changes and keep them in mind for future sections, since they show the user's preferences.